A score of 86.1% was what Balyasny Asset Management's earlier production model reached on the relevant subset of the firm's own evaluation, across thousands of tasks. Its Chief AI Officer, Charlie Flanagan, said in September 2026 that a newer model reached 89.4% on the same comparison, with its clearest strengths in complex planning, analysis and agentic execution. That newer model was Anthropic's Claude Fable 5.